**Code review: retry logic in an Okta service's token exchange**

This batch service authenticates to the Claude API through Workload Identity Federation (WIF), which trades an identity provider's JWT for a short-lived Anthropic token. It is an Okta service application that obtains JWTs through the client-credentials flow, one of the setups WIF supports alongside GitHub Actions, self-managed Kubernetes and SPIFFE issuers. Its JWTs carry a `jti` claim. In the Python below, `fetch_okta_jwt` and `exchange_jwt` are the team's own helpers, and the second one posts to `POST /v1/oauth/token`.

```python
jwt = fetch_okta_jwt()
for attempt in range(3):
    token = exchange_jwt(jwt)
    if token:
        break
```

**Blocking: the JWT is fetched outside the loop.** By default, an identity token with a `jti` claim can be exchanged only once. If attempt one is exchanged on Anthropic's side but the response gets lost, attempt two presents a JWT that was already used and is rejected with the reason `jti_reused`. Retry loops are the usual way this failure arises. A workload that fetches its own tokens should mint a new one per exchange:

```python
for attempt in range(3):
    token = exchange_jwt(fetch_okta_jwt())
    if token:
        break
```

**How to verify.** After deploying, look for `jti_reused` entries on the authentication history page in the Claude Console (`platform.claude.com/keys/workload-identity?tab=history`).

**Rejected: the proposal to turn off `check_jti`.** The pull request description suggests disabling `check_jti` on the Okta federation issuer, the resource that registers the identity provider with the organization. That option is a last resort for token sources that cannot rotate often enough, and this service can request a JWT on demand. Disabling it would also strip replay protection from all federation rules on the issuer, including those that other workloads use.